Before a release, a QA engineer at a language school is asked to confirm that the new Zoom sign-in works, and she wants a short list of checks. The sign-in uses PKCE (Proof Key for Code Exchange), in which the app makes a random `code_verifier`, sends its hash as the `code_challenge`, and later presents the verifier to get tokens.

Three tests are laid out in the Zoom plugin's PKCE guide in Anthropic's knowledge-work-plugins repository. The first verifies the format of the `code_verifier` and `code_challenge`, meaning their lengths and characters. The second verifies the SHA256 hashing by running a known verifier through the hash and comparing the output with its known challenge. The third tests the token exchange by sending a curl request to `https://zoom.us/oauth/token` and looking for tokens in the reply.